Sessions in a language-practice app can run all afternoon, so its developer wrote a function that cuts old messages out of the middle of the history. After the move to Claude Fable 5.2, the first trimmed request is rejected.

Claude Fable 5.2 uses preserved thinking. Altering an earlier part of the conversation invalidates the thinking blocks that follow the change, and by default the Messages API rejects such a request.

Two methods shorten the history without that error. One is context editing. The other is compaction, which summarizes the conversation, provided that it keeps no earlier turns after the summary. A compaction setup that places old turns behind the summary doesn't meet that condition. The developer can delete the home-made trimming function, adopt either method, and otherwise only append to the history.